`CLAUDE_CODE_EVEN_MORE_DANGEROUSLY_SKIP_PERMISSIONS`, which lets critical-path `rm` and `rmdir` commands run unprompted in Claude Code's `bypassPermissions` mode (v2.1.311 or later), has no effect when something else handles permission prompts. The handlers that block it are a `--permission-prompt-tool` or an Agent SDK `canUseTool` callback without `--permission-prompts none`, a `PermissionRequest` hook with any matcher, and a mod that handles that event. Remove the hook, mod, tool or callback, then restart `claude`. Use the variable only in an isolated environment whose contents you can afford to lose.